US-only inference, a setting on usage-based Claude Enterprise plans, does not control connectors or third-party services. It determines only where Claude's models process requests, keeping that work in the United States. When Claude works with a connected service such as Slack or Google Drive, the service handles data on its own infrastructure, which may be located outside the US. The setting does not change where those third parties operate.